**Keeping or switching a same-named plugin marketplace**

Switching a Claude Code plugin marketplace to a different source takes two steps, because Claude Code won't replace a same-named marketplace during an install: run `/plugin marketplace remove <name>` first, then retry the install that named the new source with `--marketplace <source>`. Staying with the marketplace you have takes one step, `/plugin install <plugin>@<name>`, which installs from it by name. These are the two ways out of the error that says a marketplace "is already added from a different source".